The Zoom Video SDK JWT (JSON Web Token) must be generated server-side, according to the Video SDK runbook in the partner-built Zoom plugin of Anthropic's `knowledge-work-plugins` repository. The runbook says to validate five claims in the token: `app_key`, `role_type`, `tpc`, `iat` and `exp`. It gives the `tpc` claim an extra condition, since that claim holds the topic and has to match the topic that clients join with.